Kwame, a copywriter at a marketing agency, heard that his manager knew he was "the heaviest user" of Claude Desktop and wondered how, and whether his drafts were being read.

The agency manages Claude Desktop on third-party (3P) mode from the Enterprise Admin Console and has turned on usage analytics, an option for organizations managed from that console. With usage analytics on, the organization's administrators can see each user's sessions, tokens and estimated cost. The view is per person, which explains how an administrator could tell that Kwame's counts were the highest. The usage reports his app sends to Anthropic carry counts only and contain no prompt, response or file content, so his drafts and Claude's replies are not in them.